# Handover note: looking inside a member's plugin

You are taking over plugin reviews for our Claude Enterprise organization. Most of the work uses the Plugins API, which needs an Enterprise Admin API key. The API is not offered to Claude Platform (Claude Console) organizations or to organizations with HIPAA readiness enabled. The `read:plugins` scope covers the calls below.

**Start with an ID.** A version is an immutable snapshot of a plugin's files from one upload. Its ID appears on the plugin as `served_version_id` (what members are served) or `latest_version_id` (the newest). Calling `GET /v1/organizations/plugins/{plugin_id}/versions/latest` is another way to get the newest ID.

**Fetch the files.** Put that ID into `GET /v1/organizations/plugins/{plugin_id}/versions/{version}/content`. The word `latest` does not work on this path. The response is the stored `.zip`, sent as `Content-Type: application/zip`. The content-scan result has no bearing on it, so a version that scanning keeps from members is still open to you.

**Know what trace you may leave.** When the plugin is member-owned, your download can show up on the Compliance API Activity Feed as `claude_plugin_archive_accessed`. The event contains IDs and no names: your key (as `api_actor`), the plugin, its marketplace, the version and the member who owns it. Fetching the same archive again can add a further event.

**Do not count reviews from the feed.** The API delivers a member-owned archive whether or not an event gets written, so some downloads may be missing. Downloads of organization-owned archives are never recorded there. A week with no events therefore says nothing certain about how many archives we pulled.